**I lowered `max_tokens` on the resume to save output and got `resumption_request_changed`. Is my token burned?**

The token is still the one to use. Correct the request and send it with that same resumption token.

In the Resumable Messages beta on the Claude API (header `resumption-2026-10-08`), this 400 `invalid_request_error` code appears when `max_tokens` is too low, which matches your change. It also appears when any of these differs from what the token allows:

- a field
- a beta header
- the user profile
- a block

Should the error persist after you raise `max_tokens`, compare those four, and look at key order too, because a change in key order can count as a difference.